Diagnosing a slow or failing `spawn-runner` hook in a Claude Code self-hosted environment (public beta, Team and Enterprise plans) draws on two Prometheus series from the orchestrator, the autoscaling process that runs the hook. How long hooks take is recorded in the histogram `claude_code_self_hosted_orchestrator_spawn_hook_duration_seconds`. Why they fail is sorted into six causes, `setup_error`, `session_refused`, `exec_error`, `signal`, `timeout` and `exit_code`, under the `cause` label of `claude_code_self_hosted_orchestrator_spawn_hook_failures_total`, which is available on Claude Code v2.1.341 and later.